Jonas types quickly and uses a Claude Code mod whose pane fills his whole terminal. Whenever a question pops up over that pane, his first keystrokes seem to vanish, and he has started to wonder whether his keyboard is failing.

The keyboard is fine. When a mod's pane fills the terminal, a Claude Code prompt that asks a question over it ignores most keys until the person pauses typing. Screen reader mode is the exception, with no such wait. To turn the wait off, Jonas sets `CLAUDE_CODE_DISABLE_EARLY_KEY_GUARD` to `1`:

```bash
export CLAUDE_CODE_DISABLE_EARLY_KEY_GUARD="1"
claude
```

He needs Claude Code v2.1.334 or later. The variable is ignored in project and local settings, so he uses his shell, adding the `export` line to `~/.zshrc` to keep it for every session.